skills.sh is a registry where developers discover agent skills, install them and pull a local copy into their own codebase. It was built by Andrew Qu, Chief of Software at Vercel, the platform developers use to build and deploy web applications and agents. Qu built the registry on top of the open Skills spec that Anthropic published, and he describes skills.sh as the part he added above that spec.